**Checking whether spend limits are stopping Claude users**

When an organization wants to know how its spend limits affect members, what Claude can show depends on the seat type. Organizations that have no usage-based seats can see just a current count of members who are blocked or close to their limit, because the view is designed for usage-based Enterprise plans. To find it, open Organization settings > Usage and look at the top of the page for the section named "Blocked by a spend limit".